**Q: I thought you only list the tools in the first message to Claude. Why does the Rust MCP client keep resending them?**

Resending them is deliberate. The Rust client in the Model Context Protocol (MCP) "Build an MCP client" tutorial includes the MCP server's tools in every Messages API request so that Claude can keep calling them across turns. One user query can take several rounds: Claude asks for a tool, the client runs it and sends back the result, and Claude may then ask for another. The `request_model` method builds each request this way:

```rust
let request = MessagesRequest {
    model: MODEL_ANTHROPIC,
    max_tokens: MAX_TOKENS,
    messages,
    tools: &self.tools,
};
```

Since follow-up requests go through the same method as the first one, the `tools` field is filled from `self.tools` each time.